**Q: If I bring my projects from the standalone Claude Science app into Claude, will my colleagues see them right away?**

No. Projects that you add to Claude at claude.ai/move-claude-science are private to you until you share them.

One qualification applies on Team and Enterprise plans. There, the projects you add are stored in your organization's account, and your organization may be able to access them, for example through data exports. On those plans, "private until shared" describes who you have shared the project with. It doesn't rule out access by the organization that holds the account.